At a ticket-booking startup, a developer has glued three agents together with a script: one edits code, one reviews it, one writes tests. She wants to delete the script. In Claude Managed Agents (beta), a coordinator agent with a `multiagent` setting receives delegation tools automatically and decides when to use them, while the client creates one session and reads one stream. With `reviewer` and `test_writer` already created as agents, the Python SDK call is:

```python
lead = client.beta.agents.create(
    name="Engineering lead",
    model="claude-opus-5-6",
    system="Make the change yourself, then delegate review and tests.",
    multiagent={"type": "multiagent_20261001",
                "subagents": {"type": "enabled", "predefined_agents": [reviewer.id, test_writer.id, {"type": "self"}],
                              "inline_agents": {"type": "disabled"}},
                "workflows": {"type": "enabled", "predefined_agents": [reviewer.id],
                              "inline_agents": {"type": "disabled"}}},
)
```

`subagents` lists the agents the lead can spawn into threads, including `self`, a copy of the lead. `workflows` lists the agents for workflow runs, which suit work with many pieces.